Key rotation and a follow-up `user.message` are two steps in stopping a Claude Managed Agents (beta) agent, in addition to the interrupt. If a key might be exposed, rotate it at the service that issued it. If the agent has workflow runs open, send a `user.message` that asks it to stop them, because `user.interrupt` ends none. Both steps apply on Claude Models on Google Cloud (Anthropic managed), where revoking Google Cloud access does not stop the agent.